Claude Managed Agents' Python reference custom tool loop takes the state of every tool call from the events of the session itself. That design lets it reconnect when a stream drops and carry on when the process is restarted, neither of which the simple streaming loop can do. The recovery has a cost that tool authors must plan for: any tool that was mid-run when the process died is executed again, so each tool has to be safe to repeat.